Forwarding an agent's signed identity token from self-hosted Claude Managed Agents to a downstream tool would give that tool something it could use to act as the agent at the token's audience until expiry. The token should therefore stop at the component that received it. That component, the MCP gateway, makes each tool call using its own credential and keeps the token to itself.